Marcus's monitoring job that checks skill revisions started failing with status 400. His error handler logs only the status number and labels every 400 as a malformed request, so he has been hunting for a typo in the URL.

A 400 from the Claude API's List Skill Versions endpoint (beta reference, `GET /v1/skills/{skill_id}/versions`) can carry a more specific code. Two are listed for this endpoint, both with HTTP status 400: `claude_code_key_creator_not_member` and `organization_on_hold`. The code is found at `error.details.error_code` in the response body.

Marcus should extend his handler to parse the body, log `error.details.error_code`, and branch on those two values. It still needs a fallback path, because any Claude API method can also return the general HTTP errors.